SOC 2 Type II and ISO 27001 are the certifications claimed in the Claude marketplace listing of a data room product for deal teams. The listing also carries the line "No security compromises." The product is Papermark, and its plugin connects Claude to the secure workspace where a team keeps its deal documents.